**Q: I've got a great product shot, so that should be all Claude needs for a QuickDesign UGC video. It can describe the person in text, can't it?**

A product photo alone falls short, and Rule 11 of the QuickDesign CLI skill in anthropics/claude-plugins-community tells Claude to stop before generating in that case. Seedance 2.0 R2V, the reference-to-video model the skill uses by default, needs anchored references for three things: the product, the avatar or creator, and the scene or location. According to the skill, an avatar described only in prose leads Seedance 2.0 R2V to hallucinate a generic-looking person, usually a synthetic-feeling Caucasian woman in her 20s, while the scene reads as stock B-roll instead of the brand's world.